A cloud thread in a project is a kind of Claude Code cloud session that loads less of the repository's configuration than a normal cloud session. It starts without the MCP servers declared in the repo's `.mcp.json`. It also starts without the hooks and permission rules in the repo's `.claude/settings.json`. In addition, the thread can skip the repository's skills, agents and commands. All of this holds even though those files are committed and part of the repository.